The Claude Console is the entry point to Anthropic's Verification Portal for organizations on Claude Platform on AWS or Claude Models on Google Cloud (Anthropic managed) that want the terms for end-customer zero data retention (ZDR), which is ZDR offered to a company's own customers. Before accepting those terms on any cloud platform, the company contacts its Anthropic account team, which might need to set up access. ZDR shouldn't be assumed to be on there until the account team confirms it.